**We never configured `mcpScheduledTaskApprovalLifetimeDays`. How does someone let their scheduled task send files?**

In Claude Desktop on 3P 19.56994.0 or later, with that key not set, the user opens a task or a local Code session, asks Claude to exchange a file with the managed MCP server in question (a connector deployed by your organization), and approves when asked. That approval then lets the scheduled task exchange files with the server when it runs on its own. Sending and saving need one approval each.

Check `mcpPersistentAlwaysAllowEnabled` as well. If you set it to `false`, the approval lasts only until that session ends, and scheduled runs that nobody attends exchange no files with the server.